An engineering manager had requests from finance, marketing and support, each wanting its own AI agent, and far too few developers to build separate systems for all of them. He also needed a timeline to show leadership. Anthropic's guide "Building AI agents for the enterprise," announced on April 30, 2026, addresses both problems. It covers how to bring agentic AI capabilities to every team in an organization with Claude Cowork, an Anthropic product, without requiring a custom build for each team. That was the constraint he faced, since a separate build per department was out of reach. For the schedule, the guide includes a six-month deployment framework for rolling out Claude Cowork.